**What's the gray text that appears in my Claude Code input box, and how do I get rid of it?**

Those grayed-out predictions are prompt suggestions. The `promptSuggestionEnabled` setting shows or hides them; it's a Boolean, defaults to `true`, and works in any settings file. To hide them, either turn off **Prompt suggestions** in `/config` or set the key to `false`:

```json
{
  "promptSuggestionEnabled": false
}
```

If the gray text is still there afterward, look at your environment, because the variable `CLAUDE_CODE_ENABLE_PROMPT_SUGGESTION` takes precedence over the key for one session. The key also has no effect on Amazon Bedrock, Google Cloud's Agent Platform, and Microsoft Foundry, or with telemetry off; there only `CLAUDE_CODE_ENABLE_PROMPT_SUGGESTION=1` turns suggestions on.